**Where code from a Claude Desktop chat runs**

Any code that Claude executes during a Chat conversation in Claude Desktop on third-party (3P) stays inside a sandbox, and the host itself is never the place where it runs. A shell on the host isn't available to Claude in these conversations. Whether even the sandbox is used comes down to one feature: while it is turned off, the app doesn't start the sandbox VM for Chat at all. That feature is advanced file analysis.